**Confirming that a memory was deleted on Amazon Bedrock**

After a successful delete of a memory from a memory store, the Claude API on Amazon Bedrock answers with a confirmation object. A sample 200 body from the beta Delete a Memory endpoint shows the shape, using stand-in text for the IDs:

```json
{"id": "id", "memory_id": "memory_id", "type": "memory_deleted"}
```

The `type` field reads `memory_deleted`, and it appears alongside `id` and `memory_id`. The name of this return type is `BetaManagedAgentsDeletedMemory`.